# Choosing a follow-up action after you pause an agent

A pause on a self-hosted Claude Managed Agents server interrupts an agent's running sessions and refuses new work, but several risks need a second action. Match your concern to a row.

| Your concern | If you do nothing | Action |
| --- | --- | --- |
| Pushes to a repository | Git transfers through the server end within about 10 seconds. | Stop the sandbox to end them sooner. |
| Outbound traffic with credentials | The egress gateway can send credentials for 1 minute and keep connections for 2 minutes. | Stop the sandbox to cut its traffic earlier. |
| Bad memories | The worker's token can write to memory stores for up to an hour, even at `paused`. | Do all the steps to stop the sandbox, and audit memory changes. |
| Work delegated by another agent | The coordinator's session isn't paused, its sandbox can keep its access, and the subagent's calls can start or finish at `paused`. | Pause each coordinator. |
| A call that could repeat later | An interrupted call can run again after the next message. | Archive the session, in the order below. |

**Finding coordinators.** The list of the paused agent's sessions omits them. Look for sessions that have the agent in `agent.multiagent` (`Agent.Multiagent` in C# and Go).

**Archiving safely.** This action has no undo, and the session can lose `/workspace` at the stack's next check, which can come at once. Follow all the sandbox stop steps, copy the files, and archive last. If an administrator set the pause, the built-in roles allow only an administrator to archive the session.